The owner of a yoga studio collects class feedback through Jotform. On Friday she has no time to read every entry. She wants to know how many people replied this week, what the average rating was, and what complaints keep coming up.

Those are questions for `analyze-submissions`, one of six skills in the Form Creator plugin for Claude. The plugin's marketplace listing describes it as answering questions about what people answered on a form, such as counts, averages, ratings, trends, common themes or a summary. This week's responses are included in what it can cover.

With her Jotform account connected, the owner can ask how many responses arrived or request a summary. Reading individual entries is the job of a different skill, `list-submissions`.